**Running a repeating Claude Code prompt for longer than 30 days**

A prompt that must repeat for more than 30 days has two routes in Claude Code. One is to cancel and recreate the session task before day 30 arrives. The other is to use cloud scheduled tasks or Desktop scheduled tasks. The reason is task expiry: 30 days after creation, a recurring session-scoped scheduled task fires a final time, provided the session is still running, and removes itself. The 30-day figure applies to tasks created on v2.1.330 or later, while older ones last 7 days.